**Q: I added `ANTHROPIC_MODEL` to my shell config and ran `source` on it. That's the whole setup for a default Claude Code model, isn't it?**

Two steps remain. Once you have run `source ~/.zshrc` (zsh) or `source ~/.bashrc` (bash), close the terminal completely and reopen it. Then launch Claude Code in that fresh terminal session:

```
claude
```

The model whose ID you exported in `ANTHROPIC_MODEL`, for example `claude-opus-5-5` for Opus 5.5, is now the default for all future Claude Code sessions in the terminal. To verify it, type `/status` inside Claude Code, which displays the model currently in use.